**Random or systematic sampling: which one does the sox-testing skill use, and when?**

It depends on the kind of control. In the sox-testing skill, part of Anthropic's Finance & Accounting plugin in the anthropics/knowledge-work-plugins repository, random selection is the default for transaction-level controls. Random numbers are generated to pick specific items from the population, and the picks must give coverage across the full testing period.

Systematic selection is the method for periodic controls. Items are chosen at fixed intervals, beginning from a random start point, and the selection has to represent all sub-periods. Either way, the chosen method is recorded in the "Selection method" line when the sample is presented.